**Q: I'm not a programmer, so I figured MCP with Claude is off limits for me. True?**

No. Using Claude Connectors, the pre-built integrations that run on the Model Context Protocol (MCP), requires no coding. Anthropic's October 31, 2025 article sums up the process this way: "Browse, install, authenticate. That's it."

Programming comes in only if you build a custom MCP server, the component that makes an application's tools and data available to AI. That requires knowledge of TypeScript or Python. Anthropic says creating your own server takes some work but isn't too complex for someone who knows one of those languages. It also says the growing connector library covers most mainstream tools, so you may find that the integration you need is already built.